**Q: Our platform team just enabled Claude in Microsoft Foundry. What tool shows what it's costing us, and what will the numbers look like?**

Cost visibility comes from Azure Cost Management. It presents Claude in Microsoft Foundry spend as aggregated Claude Consumption Units (CCUs), so expect a combined unit count rather than prices per million tokens.

A CCU is the unit used for marketplace invoicing and is fixed at $0.01 USD, which makes the aggregate easy to read: 100 CCUs equal $1.00 USD, and 30,000 CCUs equal $300. Anthropic arrives at that quantity by rating your token usage in USD, applying any negotiated discount, and converting the result. It reports the quantity to the Azure Marketplace hourly, before tax.